`client.Organization.Analytics.Skills.List` and `client.Organization.Analytics.Artifacts.List` belong to the Anthropic Go SDK's organization analytics. The skills method accepts `anthropic.OrganizationAnalyticsSkillListParams`, issues GET `/v1/organizations/analytics/skills`, and gives back pages of `anthropic.AnalyticsSkillActivity`. The artifacts method accepts `anthropic.OrganizationAnalyticsArtifactListParams`, issues GET `/v1/organizations/analytics/artifacts`, and gives back pages of `anthropic.AnalyticsArtifactActivity`. Both also return an `error`.

```go
client.Organization.Analytics.Skills.List(ctx context.Context, query anthropic.OrganizationAnalyticsSkillListParams) (*pagination.PageCursor[anthropic.AnalyticsSkillActivity], error)

client.Organization.Analytics.Artifacts.List(ctx context.Context, query anthropic.OrganizationAnalyticsArtifactListParams) (*pagination.PageCursor[anthropic.AnalyticsArtifactActivity], error)
```